The business-context-currency-timezone skill is part of Business Context Skills - Automations.app, a plugin in the Claude marketplace. It specifies the reporting currency, the FX (foreign exchange) source and date, the time zone and the calendar cutoffs. According to the plugin's listing, it does this without silently combining incompatible metrics.